**Silly question maybe, but when I send Claude a paragraph, does it read the letters directly? I never see any of these "tokens" people talk about.**

Claude doesn't process your characters as they are. The text you provide, which is a series of characters, is first encoded into a series of tokens, and those tokens are what the model processes. A token is the model's smallest unit and may be a word, a subword, a character, or a byte. You haven't noticed them because tokens typically stay hidden when you interact with a language model at the level of text. They become relevant once you examine the model's exact inputs and outputs.